**Adding a title, context or citations to an uploaded PDF**

Suppose a PDF or text file is stored with the Claude Files API, and a Messages API request should turn on citations for it, label it, or supply background about it. All three settings live on the block that references the file, at the same level as `source`, and each can be omitted. Citations come from `"citations": {"enabled": true}`, the label from `title`, and the background from `context`. The block that accepts them is the `document` block:

```json
{
  "type": "document",
  "source": {"type": "file", "file_id": "file_011CNha8iCJcU1wXNR6q4V8w"},
  "title": "Quarterly Report",
  "context": "Sales results for the third quarter",
  "citations": {"enabled": true}
}
```